Key Tables, in the domain template of the data-context-extractor skill (Anthropic's Data Analyst plugin), gives every documented table its own entry with five header fields:

```markdown
### [TABLE_1_NAME]
**Location**: `[project.dataset.table]` or `[schema.table]`
**Description**: [What this table contains, when to use it]
**Primary Key**: [COLUMN(S)]
**Update Frequency**: [Daily/Hourly/Real-time] ([LAG] lag)
**Partitioned By**: [PARTITION_COLUMN] (if applicable)
```

The update frequency is recorded together with its lag, and the partition column appears only where one applies. Further tables repeat the same format.